**Q: Before touching the scaffold rules in a Claude API agent's prompt to save money, how can I tell which ones actually do anything?**

Run an engagement census on transcripts you already have. For each scaffold instruction (a rule about how the agent should work), identify the artifact it demands, then count how often that artifact appears. Useful things to tally include plan-file writes, forced reasoning blocks, capped or repeated reads, test-suite runs after each edit, and narration phrases. Subtract the prompt's own occurrences of each marker from the totals, because static text would otherwise be counted as activity. Do this before editing anything: prompt cost follows the actions that instructions trigger, and the census shows which instructions trigger them.